A server's `name` in the `mcp_servers` array is the unique identifier that the MCP connector, a beta feature of the Claude Messages API, uses for a remote Model Context Protocol (MCP) server. Claude Opus 5.6 and Claude Sonnet 5.6 requests have this value checked by the API. A name that is empty, is too long, or holds an unsupported character, like the colon in `localhost:8080`, draws a 400 response with error code `mcp_server_name_invalid`. Keep the name short and limit it to ASCII letters, digits, hyphens and underscores:

```json
{
  "type": "url",
  "url": "https://example-server.modelcontextprotocol.io/sse",
  "name": "example-mcp"
}
```